Choosing an off value that the model supports does not guarantee that a no-thinking request to the Claude Messages API succeeds. Other features in the same request can still cause a 400 error once thinking is off. Two are incompatible with it: thinking block clearing, and the `block_binding` field that belongs to preserved thinking. A request has to leave out both of them, or else keep thinking on.